Hannah's error handler for a video-cataloguing agent crashed on an empty value. It assumed that every storage failure names the folder involved. The agent runs on Claude Managed Agents on Amazon Bedrock (beta API), and the `session.error` event returned by `GET /anthropic/v1/sessions/{session_id}/events` had the error type `s3_mount_error` with `path` set to null.

`s3_mount_error` is the general type for mounts: a mount failed, and no more specific error type, such as `s3_access_denied_error` or `s3_not_found_error`, describes the cause. The service can also send it with a null `path` when the sandbox is not ready in time. In both cases no tool runs in the sandbox until it starts successfully. Hannah changes her code to accept `path` as a string or null and to log the error's `message`.